`bill_to` with the value `self` is one of two ways to send a Claude API message batch request that your own organization pays for. The other is to include no `billing_policy` field at all. Both matter to apps that use Linked billing, the beta Claude Platform OAuth feature that charges usage to a customer's Claude organization, because Message Batches can't bill a customer. With either form, the batch request is billed to you as usual.